Centralized management for Claude is an administration feature that Anthropic announced as available in beta on November 5, 2026. The Claude changelog entry for it is filed under IT and admins and lists two account types, Enterprise and API. The feature runs single sign-on, SCIM directory sync, domains and groups from a company's parent organization, which is the entity representing the company across its Claude Enterprise and Claude Platform organizations.